The Fusion backend of the Claude for Manufacturing plugin performs real-time modeling and command-based operations on whatever design is currently open in the Fusion desktop app. It is limited to the desktop app and does not work with Fusion's web client at all. It also has no server-side fetch path, so a skill can act only on a document that is already open on the user's machine.